"I already told it our lighting rig has no moving heads," writes a stage manager testing a theater-production assistant. Each new conversation is a new session, and the developer has been pasting old transcripts into the first message to compensate.

Memory stores in Claude Managed Agents (beta) give an agent persistent memory across sessions. A store is attached through the `memory_store` session resource, and stores support preconditions, versions and redaction.

The beta headers need care. Calls on `client.beta.memory_stores.*` use `agent-memory-2026-07-22`, which the SDK sets automatically. Adding `managed-agents-2026-04-01` to such a call sends both headers and returns a 400. Attaching a store to a session is a session call, so it still uses `managed-agents-2026-04-01`. On a self-hosted sandbox, the SDK worker syncs a local copy of the store.